Sending Claude a prompt and getting a generated reply back is the standard kind of call on Claude Platform's Messages API. Such calls qualify for zero data retention (ZDR), but it would be a mistake to read that as a promise without exceptions. Some models are subject to restrictions on this eligibility, and the term for them is Covered Models. The complete status reads "Eligible (restrictions apply to Covered Models)".